On Google Cloud (Anthropic managed), the beta Delete Environment endpoint sits under `claude.googleapis.com`. The URL contains the Google Cloud project, the `global` location and the workspace ID, followed by `/invoke/v1/environments/` and the environment's ID. Authentication uses a bearer token printed by `gcloud`.

```bash
curl https://claude.googleapis.com/v1/projects/$ANTHROPIC_GOOGLE_CLOUD_PROJECT/locations/global/workspaces/$ANTHROPIC_GOOGLE_CLOUD_WORKSPACE_ID/invoke/v1/environments/$ENVIRONMENT_ID \
    -X DELETE \
    -H 'anthropic-version: 2026-10-21' \
    -H 'anthropic-beta: managed-agents-2026-04-01' \
    -H "Authorization: Bearer $(gcloud auth application-default print-access-token)"
```